By day, a product-description generator for furniture stores streams drafts to shop owners as they type. By night, it rewrites whole catalogs as a bulk job. All of it runs on Amazon Bedrock, and the team wants to know which paths can name the store behind a request.

Claude Platform user profiles attribute requests to end customers, and most paths support them. They work on Claude in Amazon Bedrock (`bedrock-mantle`). On Claude on Amazon Bedrock (`bedrock-runtime`), they work with the Messages API, `InvokeModel`, and `Converse`, streaming included, so the daytime traffic can carry `user_profile_id` in the request body.

The nightly run is different: the ID must be left out of batch inference jobs. It must also be omitted for Claude Opus 4.1. Any request sent without the ID isn't attributed to an end customer, so the catalog rewrites will go unattributed.